Spend limits and billing live in two places on Claude Platform on AWS. To cap spending, use the Claude Console. The charges themselves come through AWS Marketplace. A team arriving from an existing Anthropic organization with prepaid credits will find that the new organization's usage isn't billed that way; it's billed in Claude Consumption Units.